The technical founder of a small startup has put off configuring Claude Code's auto mode because she believes she must first inventory every server and bucket. Meanwhile the classifier, which reviews tool calls in place of routine permission prompts, trusts only her working directory and the current repo's configured remotes.

`autoMode.environment`, the list of trusted infrastructure, can be built in stages. She starts with the defaults and adds her source control org and key internal services:

```json
{
  "autoMode": {
    "environment": [
      "$defaults",
      "Source control: github.example.com/acme-corp and all repos under it",
      "Key internal services: Jenkins at ci.example.com"
    ]
  }
}
```

Trusted domains and cloud buckets come next. The remaining entries can wait, and she fills them in as blocks come up. After each save to `~/.claude/settings.json`, `claude auto-mode config` lets her confirm that the rules include the new entries.